With Claude Fable 5.1, prompt caching has separate prices for writing to the cache and reading from it. A 5-minute cache write is $12.50 / MTok and a 1-hour cache write is $20 / MTok, where MTok means one million tokens. Both writes cost more than the $10 / MTok base input rate. A cache read is $0.25 / MTok, equal to 2.5% of that base input price. The read percentage differs by Claude model, so it should not be assumed for others.